A CI run needs the human gate of the Claude Cookbook's MongoDB Atlas fraud-review agent to resolve in a repeatable way. The agent runs on Claude Managed Agents and normally pauses for a person on risky calls, and setting `AUTO_APPROVE=1` resolves that pause deterministically. A separate setting covers the choice of model: the agent runs on `claude-haiku-5-5` unless `COOKBOOK_MODEL` names a different one.